**A config file that never mentioned how hard to think**

A ski resort runs a small agent that turns lift sensor logs into a morning operations report. The job is narrow and clearly defined, and the developer wants it finished before the first chair moves. Claude Sonnet 5.6 suits it: the model offers the best combination of speed and intelligence for well-scoped coding, agent, and enterprise workloads.

One detail needs attention in the move from Claude Sonnet 5.5. The resort's requests never set an effort level, so they have been running at Claude Sonnet 5.5's default of `high`. Claude Sonnet 5.6 defaults to `medium`, so the same requests drop a level. To stay at `high`, the developer sets it explicitly. A given level doesn't mean the same amount of thinking on each model, so several levels are worth testing on real logs.